**Hi, beginner question. I skipped an empty reply from Claude, my job isn't done, and it just printed something. Where do I put that output?**

If the last `user` message holds the call's first running result (your initial "still working" answer to the async tool call), put it nowhere for now. Output doesn't belong in that block, and on the Claude API a message fits only one result per call. Leave the block as it is, keep waiting, and include the output in the call's final result.

If you want Claude to see it sooner, send the request again. Once Claude has responded, deliver the output as a late result, which is a further `tool_result` for the same call with `"status": "running"`.